Your chats with Claude, your goals, the feedback ratings and notes you submitted, and the record of how long Claude was open all survive when you clear your saved monthly recaps. The option that clears them is "Delete stored reflections," located on the Reflect page where Free, Pro, Max and Ultra users read their usage summary. A recap can come back afterward: opening the page again while memory is turned on may produce a fresh one.